**Q: The plugin-dev sample review agent ranks findings high, medium, low?**

No, it uses different labels. The `code-quality-reviewer` agent, the sample in the AI-Assisted Agent Generation Template of the plugin-dev plugin for Claude Code, is told to assign a severity of critical, major or minor. Critical issues must be fixed, major issues should be fixed, and minor issues are nice to fix. Its system prompt asks for a structured review in six parts and requires file names and line numbers for all findings:

```markdown
1. Summary (2-3 sentences)
2. Critical Issues (must fix)
3. Major Issues (should fix)
4. Minor Issues (nice to fix)
5. Positive observations
6. Overall assessment
```